Code review on a museum audio-guide writer stalls over one question: why does the new link-status check make a raw web request when every other Claude call in the repository goes through Anthropic's SDK?

The raw request is correct. In Claude Platform OAuth (beta), checking whether a customer is linked means calling `GET /v1/user_profiles/{id}` with the app's client ID in `oauth_app_id`, and the Anthropic SDK doesn't send that parameter. Anthropic's own sample therefore calls the endpoint over HTTP with cURL:

```bash
curl "https://api.anthropic.com/v1/user_profiles/uprof_01HV9Z?oauth_app_id=clid_01ABcDeFgHiJkLmNoPqRsTuV" \
  -H "authorization: Bearer $ANTHROPIC_AUTH_TOKEN" \
  -H "anthropic-version: 2026-10-21" \
  -H "anthropic-beta: user-profiles-search-2026-08-30"
```

All three headers belong in the request. The bearer value is the access token of the app's operator service account. Keep `ANTHROPIC_AUTH_TOKEN` set only where cURL runs, because the SDK and CLI would use it in place of federation.